Hana is sketching the startup code for a conference app that lets attendees enter webinars from their phones. She has the pieces but is unsure whether to attach her handlers before or after joining, and where authentication fits.

For a Zoom Meeting SDK app in React Native, the preflight runbook in the Zoom plugin for Claude gives a four-step lifecycle order:

1. Initialize the SDK and register event handlers.
2. Authenticate the SDK session/token.
3. Join or start the meeting or webinar with role-appropriate credentials.
4. Handle in-meeting events and network/media state updates.

That settles both of her questions. Handler registration belongs in the first step, alongside initialization, and authentication comes second, ahead of any join or start. At step three, the credentials she passes have to suit the person's role.